**The beta goes on every request**

Working on a gardening advice app, a Python developer wants refused pest-control questions handed to a second model automatically. She plans to turn the behavior on in the first message of a chat and wonders whether later turns need anything extra.

They do. Server-side fallback, which has the Claude API rerun a refused request on another model within the same call, is in beta. Each request that uses it must send the beta `server-side-fallback-2026-07-01`, including later turns of a conversation, which also keep `fallbacks`. In the Python SDK, the call goes through `client.beta.messages.create` with the beta named in the `betas` list:

```python
client = anthropic.Anthropic()

response = client.beta.messages.create(
    model="claude-opus-5-6",
    max_tokens=1024,
    fallbacks="default",
    messages=[{"role": "user", "content": "How do I keep slugs off lettuce?"}],
    betas=["server-side-fallback-2026-07-01"],
)
```